**Selecting an inference region on Google Cloud**

Choosing the region where inference runs is possible with only one of the two Google Cloud options in Claude Desktop on third-party (3P), the mode in which the organization picks its inference provider. That option is Google Cloud's Agent Platform. If a workspace shows a default inference geography of `global` that can be read but not edited, it is behaving as every workspace does on Claude Models on Google Cloud (Anthropic managed).